**With server-side fallback on, can I delete my refusal handling?**

No. Server-side fallback has the Claude API retry a refused request on another model in the same call, but a refusal remains possible. If a streamed response finishes with the stop reason `refusal`, no model answered, and your app should discard whatever text streamed. The stop reason arrives in the `message_delta` event. In the Python SDK, where `stream` comes from `client.beta.messages.create` with `fallbacks="default"` and `stream=True`:

```python
text = ""
for event in stream:
    if event.type == "content_block_delta" and event.delta.type == "text_delta":
        text += event.delta.text
    elif event.type == "message_delta" and event.delta.stop_reason == "refusal":
        text = ""
```

This beta feature needs the header `server-side-fallback-2026-07-01` and is available on the Claude API and Claude Models on Google Cloud (Anthropic managed).